Delaying two changes until just after a compaction brought a session to $0.75 USD, against $0.92 USD when they rode on the compaction-triggering request and $0.95 USD when made mid-session, with accuracy differences inside run-to-run noise. The changes were an effort switch and one added tool, both of which invalidate the Claude prompt cache. These figures come from Anthropic's long issue-triage sessions on an earlier Claude model without the prefix check. Where a model runs that check, add the tool in a message, which is in beta.